**Why an instruction's position matters: prompt caching and system messages in the Claude Messages API**

Prompt caching lets a request reuse the already processed beginning of a prompt, called the prefix. The prefix is hashed in a fixed sequence: `tools` first, `system` second, `messages` last. A hit occurs only when everything up to the cache breakpoint, the point where the cached portion ends, is byte-for-byte identical to a recent request.

The top-level `system` field therefore lies close to the start of what gets hashed. Appending a single sentence to it alters the hash, and the request loses the cache for the system prompt along with all cached messages behind it.

A mid-conversation system message avoids that loss on models that support it, such as `claude-opus-5-6`. It is an entry with `"role": "system"` placed at the end of the message history:

```json
{"role": "system", "content": "From now on, write all SQL as parameterized queries."}
```

Nothing ahead of the entry has changed, so the cache entry continues to match and the new message is the only fresh input. Policy or persona changes in long agentic sessions are a natural use: after dozens of cached turns, putting the SQL rule in `system` would reprocess the whole history. The same holds for context that must be authoritative yet changes too frequently to sit in the prefix, such as a session deadline, a freshness note or a change in tool availability.

A `user` message would also sit at the end, but with different authority. User turns count as coming from the end user and system messages as coming from the application operator, and the system instruction prevails when they conflict.